**Q: Hi! Our admin added plugin marketplaces for the company. Where do I find them in Claude Code, and why did a plugin I got from the plugin directory stop loading?**

Run `/plugin` in Claude Code. Marketplaces from the Enterprise Admin Console's **Plugin marketplaces** field (**Organization settings > Desktop 3P**, **Plugins** page) are listed there as `offered by your organization`. You might not see all of them, because Claude Code skips some, such as marketplaces that need a helper script or that set a level for each plugin.

Your missing plugin comes from the same setting. With your organization's **Plugin marketplaces** in place, developers can't use the plugin directory (`/plugin directory`), and plugins installed from it don't load.